**Worked example: following a token's lifetime through the Zoom Video SDK contract**

Suppose a developer is testing a token backend against the Video SDK Token Contract Test Spec, which ships with the video-sdk skill of the partner-built Zoom plugin in Anthropic's knowledge-work-plugins repository. The question is how long a token lasts, known as its TTL or time to live.

**The request.** Along with the required fields, the developer's iOS client sends `expirationSeconds`. This input is optional, and it overrides the TTL only within the policy window. The client omits the contract's other optional input, `roleType`, which would shape the role or permissions in the token claims.

**The backend's obligations.** One required assertion is that the token TTL be short-lived and policy-compliant, so the developer checks the issued token against that rule. Next the developer sends deliberately invalid input, because another assertion requires the backend to answer it with a structured 4xx error payload.

**The response.** For the valid request, three fields must be present. `token` holds a short-lived Video SDK JWT (JSON Web Token). `expiresAt` gives the expiration as an absolute timestamp. `sessionName` echoes the identifier of the session being joined. The developer confirms all three, since a response missing any one of them breaks the contract.

**The failure.** The client then tries to join and gets `token expired` immediately. For that symptom the spec names two things to check: server clock drift and the TTL config. The developer therefore inspects whether the server's clock has drifted from the correct time and reviews how the TTL is configured.